**`BetaBrowserTypeInput` (Claude beta Messages API)**

`BetaBrowserTypeInput` is the input object for the `type` tool of the browser toolset in the Claude beta Messages API. The tool types a literal string at the current focus. Its `text` field is a required string that holds the text to type, and its `tab_id` field is optional and names the tab to act on.

```json
{
  "text": "hello world"
}
```